A crossword hint app has a "show me how you got there" button, and the panel it opens is blank. The C# code reads the thinking blocks from Claude Opus 5.6 correctly, but their text is empty.

That is the default on the Claude API for Fable 5/5.1/5.2, Mythos 5/5.1/5.2, Opus 4.7+ and Sonnet 5+: thinking display is omitted, so thinking text comes back empty. Receiving it is an opt-in, made in the Anthropic C# SDK through the `Display` property of the adaptive thinking config. With `client` as an `AnthropicClient`:

```csharp
var response = await client.Messages.Create(new MessageCreateParams
{
    Model = "claude-opus-5-6",
    MaxTokens = 16000,
    Thinking = new ThinkingConfigAdaptive { Display = Display.Summarized },
    Messages = [new UserMessageParam { Content = "Five letters, a river in France, starts with L." }],
});
```

With `Display.Summarized` set, the app reads the text from the `Thinking` property of each `ThinkingBlock`.